**The writing speed note for Claude Sonnet 5.6**

The writing speed note is a short piece of text that the Claude API adds to the system prompt to tell Claude Sonnet 5.6 roughly how fast it writes. It is added even when the request includes no system prompt, and no request parameter disables it. You aren't billed for the note's text. It does count toward the context window and toward any task budget. Claude Sonnet 5.6 might mention its speed or repeat the note in a response.